**Writing like an employment lawyer, formatting like a product lawyer**

Claude can be taught to write in the manner of an employment lawyer, or to lay out memos as a product lawyer would, according to "How Anthropic's legal team cut review times from days to hours with Claude," published by Anthropic on December 8, 2025. Employment, commercial, privacy and corporate practice are each listed there as specialties served by different instruction sets. The mechanism is Skills: files that package expertise into reusable workflows and that Claude loads when a task makes them relevant.